"Invalid cross-device link" (`EXDEV`) between two top-level directories such as `/tmp` and `/home` appears in a Linux sandbox when each top-level directory is bound writable and so acts as a filesystem boundary. `mv` recovers by copying; `ln` and a raw `rename(2)` simply fail. Beneath that level, every ancestor of a protected path is pinned as a mountpoint, other write roots included, which is why `mv /work /work.bak` returns `EBUSY` when `/work` holds a protected path under `allowWrite: ["/", "/work"]`. Both effects follow from setting `allowWrite: ["/"]` in Anthropic Sandbox Runtime (srt).